**Our sessions upload to S3 and run predictions on Google Cloud's Agent Platform through the self-hosted Agent Proxy. Should I still block `all` dangerous cloud calls?**

`all` would break that work. It suits sessions that do only S3 reads, Google Cloud `GET` reads, and BigQuery queries: AWS calls are then limited to S3 reads on a bucket's own host, and a `gcp_access_token` entry passes only BigQuery queries and jobs plus `GET` and `HEAD` reads that no type blocks.

When sessions write, call other AWS services, or send Google Cloud calls as `POST` (predictions are one example), omit `read-only` and list only the types whose calls sessions don't need. To block the other four:

```
SELF_HOSTED_AGENT_PROXY_BLOCK_DANGEROUS_CLOUD_CALLS=secrets,credentials,compute,storage
```

The blocks are best effort, so keep the identity's permissions tight too.